# Who places the breakpoint? Manual and automatic caching with Claude API tools

A cache breakpoint marks where a cached prefix ends. In a Claude API request with tools, some breakpoints sit exactly where the developer writes them, some are positioned by the API from the developer's marker, and one kind is added by the API alone.

## Placed directly

With individually defined tools, the developer adds `"cache_control": {"type": "ephemeral"}` to the last item of the `tools` array, next to its `name`, `description` and `input_schema`. All definitions from the first tool up to and including that one are then cached.

## Resolved from a toolset entry

An `mcp_toolset` expands into tools whose order the developer does not set. The marker is written on the `mcp_toolset` entry, and the API attaches the breakpoint to whichever expanded tool comes last.

Computer use and browser use toolsets take the marker on their entry as well, with the breakpoint landing after the toolset's definition. Their members load together as one definition, which is why `cache_control` is not accepted within a member's `configs` entry.

## Added by the API

Web search, web fetch and code execution are examples of server tools. After one of them returns, the API sets a breakpoint on the result before the agentic loop runs its next iteration. Subsequent iterations of the same request read the lengthening prefix from cache rather than processing it again.

Two conditions govern this breakpoint. It appears only when the request already contains a `cache_control` marker, so uncached requests never receive it. Its TTL (time to live) is always the default 5 minutes, whatever TTL the developer's markers use. The writes are reported in `usage` under `cache_creation.ephemeral_5m_input_tokens`, which can show writes even when every marker in the request specifies a 1-hour TTL.